SEP-1302, a Model Context Protocol (MCP) proposal created on 2025-08-05, gave formal definitions to two terms: "Working Group" and "Interest Group". Both had been introduced earlier, in SEP-994, as ways to facilitate MCP sub-communities for discussion and collaboration. SEP-1302 set out what each kind of group is meant to achieve, how one can be created, how it is governed and how it can be retired. The proposal is Final and is kept as a historical record.